**Q: Getting `AADSTS50194: …not configured as a multi-tenant application` / `Use a tenant-specific endpoint` in the Claude Office add-in. Can I fix this with a manifest setting?**

Not on an old build; there is no manifest workaround. The debug command in Anthropic's claude-for-msft-365-install plugin traces the error to two conditions together. Your `graph_client_id` app (or the `entra_scope` resource app) is single-tenant, and the add-in build is old enough that it still requests tokens against the `/common` authority.

Newer builds resolve a tenant-specific authority automatically when `graph_client_id` is set. The fix is to have users update to the latest add-in version.